At Kenji's company, the Microsoft Foundry deployment is called `team-prod`, and behind that name runs Sonnet 5.5. He is setting up Claude Code so that requests flagged by a safety classifier re-run on another Sonnet model, but the name says nothing about the version.

For automatic model fallback on Foundry, Amazon Bedrock, or Google Cloud's Agent Platform, a deployment name that Claude Code doesn't recognize needs a mapping when it runs Opus 5 or later or Sonnet 5.5 or later. Kenji maps that version's ID to the name `team-prod` in the `modelOverrides` setting, then follows the version's own step. For Sonnet 5.5, that means starting with the full model ID and setting `ANTHROPIC_DEFAULT_SONNET_MODEL` to another Sonnet model's ID, alongside `ANTHROPIC_DEFAULT_OPUS_MODEL`.

Without the mapping, Claude Code v2.1.312 or later uses the same fallback models as for a Fable model.